# Decision Guide: Settings to Choose in a Zoom Cobrowse SDK Integration

The cobrowse guide in the Zoom plugin for Claude leaves three choices to the developer.

**Should the SDK version be fixed or follow patches?** The customer's website loads the Zoom Cobrowse SDK from a CDN with a snippet in the page's `<head>`. It defines a `ZoomCobrowseSDK` global with a stub `init`, then loads the SDK script:

```html
<script type="module">
  const ZOOM_SDK_KEY = 'YOUR_SDK_KEY';
  
  (function (r, a, b, f, c, d) {
    r[f] = r[f] || {
      init: function () {
        r.ZoomCobrowseSDKInitArgs = arguments;
      },
    };
    var fragment = a.createDocumentFragment();
    function loadJs(url) {
      c = a.createElement(b);
      d = a.getElementsByTagName(b)[0];
      c.async = false;
      c.src = url;
      fragment.appendChild(c);
    }
    loadJs(
      `https://us01-zcb.zoom.us/static/resource/sdk/${ZOOM_SDK_KEY}/js/2.13.2`
    );
    d.parentNode.insertBefore(fragment, d);
  })(window, document, 'script', 'ZoomCobrowseSDK');
</script>
```

The end of the URL sets the version with semantic versioning. Choose `js/2.13.2` to run exactly version 2.13.2. Choose `js/2.13.x` to get the latest patch at or above 2.13.0 and below 2.14.0. As of February 2026, the current version was 2.13.2.

**How long should a token last?** Customers and agents authenticate with JSON Web Tokens (JWTs), and each payload must include `exp`, an epoch expiration timestamp. Any lifetime has to fall within the allowed limits, which are 30 minutes at the least and 48 hours at the most.

**Is Bring Your Own PIN wanted?** The JWT payload accepts an optional field named `enable_byop`. Set it to `1` to turn Bring Your Own PIN on. To leave the feature off, set it to `0` or omit the field entirely.